A bad set of subagent definitions on the `claude` command line stops Claude Code v2.1.242 and later from opening a session, whereas earlier versions launched regardless. The process ends with exit code 1 and lists what went wrong under the heading `Error: Invalid --agents configuration:`. Correct every listed item in the `--agents` value, then rerun. Two cases escape this stop: safe mode ignores the flag, and resumed or continued sessions skip checking inline JSON.